**Claude Tag reported a 502 starting with "injection failed". Is that my gateway throwing an error?**

Probably not. In Claude Tag's federated agent access, an HTTP 502 whose reason begins "injection failed" usually means that AWS, Google Cloud, or your authorization server refused the token exchange. Look at that side first.

An error from your gateway would look different. A response from the gateway, or from the cloud API itself, reaches Claude as is, so it shows whatever status the other side returned.

Read the full reason, because a refused exchange is only the usual cause. In a channel with a Slack guest or a shared channel, `injection failed: this connection isn't available in this channel` means Claude can't use the connection in that channel.